At a travel startup, Fatima copies flight data out of her company's system and pastes it into each prompt by hand. She wants Claude to work with her own functions instead, possibly several within one conversation.

She should study "Tool use with Claude", a module of the Claude Academy course "Claude on Google Cloud", which covers Claude on Vertex AI. After an introduction and a project overview, it teaches tool functions, tool schemas, handling message blocks and sending tool results. Next come multi-turn conversations with tools, implementing multiple turns and using multiple tools, which fit her plan to combine several functions. The later lessons cover the batch tool, tools for structured data, the text edit tool and the web search tool. A quiz on tool use completes the module.